**Using `anthropic.types.Message` in Python message helpers**

`Message`, imported from `anthropic.types` in the Anthropic Python SDK, lets a helper recognize a complete Claude message object. In tool-enabled code for Claude on Google Cloud's Vertex AI, the application's `add_user_message` and `add_assistant_message` helpers use it in an `isinstance` check: a `Message` contributes its `content`, and anything else is stored as given. Each helper then accepts a string, a list of blocks, or a complete message object.

```python
from anthropic.types import Message

def add_user_message(messages, message):
    user_message = {
        "role": "user",
        "content": message.content if isinstance(message, Message) else message
    }
    messages.append(user_message)
```

`add_assistant_message` follows the same form with `"role": "assistant"`.